**Annotated template: asking for approval of an eval budget**

When the owner of a Claude app wants to know what a full eval run will cost, a bare dollar amount can't be checked. Send the arithmetic, filled in from a pilot (a trial run on M cases):

```
Pilot: M cases, median ~Xin / ~Xout tokens (range Xlo-Xhi).
At <model> prices ($A/MTok in, $B/MTok out): ~ $C/case (range $Clo-$Chi).
Full run = N cases × R reps × $C ~ $Y (range $Ylo-$Yhi), ~Z minutes.
```

**Xin, Xout and their range** are the pilot's median input and output tokens. Printing them exposes the assumption that everything else depends on.

**A and B** are prices per million tokens, and they must be the prices of the provider that serves the app. For direct use of the Claude API, first-party pricing is correct. It does not carry over to Bedrock, Vertex or any other provider, where the rate card has to come from that provider.

**C** is the cost of one case at those prices. **N** is the case count and **R** the repetitions per case, so their product with C is the total, **Y**. Both C and Y carry a low and a high value.

**Z** is measured and scaled, never guessed. Clock the pilot end-to-end, then multiply by N / M. A 10-case pilot that ran for 4 minutes implies 4 × (200 / 10) = 80 minutes for 200 cases.

Close the message by asking whether the amount is acceptable.